Client SDKs are the official libraries that Anthropic provides to make Claude API integration simpler. They offer type-safe handling of requests and responses, support for streaming, and built-in retry logic and error handling. Request timeouts and connection management are covered too. Header management is automatic for authentication, `anthropic-version` and `content-type`.